**I've got a saved event history with system context and custom tool results. My plan is to pass all of it in `initial_events` on a new Claude Managed Agents session. Will that work?**

Not with those event types. `initial_events`, the optional array that sends events when a session is created in the Managed Agents beta, accepts exactly two kinds: `user.message` and `user.define_outcome`. The second describes a result you want and the rubric for it.

`system.message` isn't allowed in this array, and neither is any tool-result kind, including `user.custom_tool_result`. Because validation is all-or-nothing, a single disallowed event fails the whole batch.

Keep only user messages and outcome definitions there. On models that support it, a `system.message` can be sent to the existing session through the send-events request.